`deletion_protection = false` and `enabled = false` are the two edits in the first apply of a Claude Tag Slack channel removal in Terraform. The first sits outside `settings` and the second inside:

```hcl
resource "anthropic_beta_claude_tag_slack_channel" "incidents" {
  slack = {
    workspace_id = "T01ABCD2EFG"
    channel_id   = "C0123456789"
  }

  deletion_protection = false

  settings = {
    enabled = false
  }
}
```

Claude is switched off because the Claude Tag API (beta, Claude Enterprise organizations only) usually refuses a removal while Claude is on, including by inheritance. With a restricted compliance configuration, removal works while Claude is on, so leave `enabled` unchanged. A second apply performs the irreversible removal.